# Decision guide: who checks the work of a Claude Managed Agent?

An agent built on Claude Managed Agents can have its work checked by a person or by an automated grader. These Claude Cookbook recipes show each arrangement.

**A person must approve an action before it lands.** Follow "Build an SRE incident response agent with Claude Managed Agents" (April 2026). An alert sets the agent going through logs and runbooks. It identifies the root cause and opens a pull request with a fix, and then it holds off on merging until you approve.

**A person takes part in decisions that should be kept on record.** Look at "Fraud Review Agent with MongoDB Atlas and Claude Managed Agents" (June 2026). Its fraud-review agent is human-in-the-loop, and it writes decisions and an append-only audit trail to the same Atlas cluster that acts as its retrieval engine, graph store and system of record. Three credential-safe ways to connect are shown.

**A person is involved, and you don't want to hold a connection open.** Use the `session.status_idled` webhook pattern, which supports human-in-the-loop work without long-lived connections. "Managed Agents tutorial: production setup" (April 2026) teaches it next to the `session.budget_reached` webhook, vault-backed MCP credentials, `inference_geo` pinning for residency and the resource lifecycle CRUD verbs.

**A written rubric can judge the result.** Choose Outcomes, the Managed Agents feature with which agents verify their own work in a grade-and-revise loop. In "Outcomes: agents that verify their own work" (May 2026), a writer drafts a cited research brief, and a stateless grader fetches every URL and checks every quote against the rubric. Feedback drives revisions until the brief passes. The identifiers to learn are `user.define_outcome` and the `span.outcome_evaluation_*` events.